Rebecca Forde runs Claude Code from an automated pipeline in print mode, and the scheduler sometimes stops jobs by sending SIGTERM, the termination signal. She was puzzled to find records of interrupted turns and denied tool calls that nobody had actually denied.

Claude Code 2.1.236 removed those entries. In print/SDK mode, SIGTERM no longer records an interrupted turn or synthetic tool denials before the process exits.

Two behaviors stayed as they were, and Rebecca's scripts can keep relying on them. Any commands still running are terminated, and the process still exits with code 143. After updating to 2.1.236, her pipeline can keep treating exit code 143 as the sign of a SIGTERM stop, and the interrupted turn and synthetic denials are no longer recorded.